**Q: I figured that leaving `OTEL_LOG_TOOL_CONTENT` off is enough to keep tool output out of our telemetry backend. Is that still right with Code Mode in Claude Code?**

It's the first step, but it isn't enough. In Code Mode, the experimental Claude Code feature where Claude writes JavaScript that makes tool calls, the code can read far more than it shows Claude. If your OpenTelemetry backend shouldn't receive what those calls return, leave `OTEL_LOG_TOOL_CONTENT` unset and also leave these four variables unset:

- `OTEL_LOG_TOOL_DETAILS`
- `OTEL_LOG_RAW_API_BODIES`
- `OTEL_LOG_ASSISTANT_RESPONSES`
- `OTEL_LOG_USER_PROMPTS`

Each of the four can send parts of that output to the backend. Decide what you export before your users turn Code Mode on.